**Could Claude find the tables on scanned pages ahead of our OCR step?**

*Experienced with OCR, new to Claude. Is region-finding something it's meant for, and what's the catch?*

Yes. Claude can locate and label regions of an image, returning bounding boxes for tables, form fields, chart elements or UI components. OCR pipelines are a typical use, along with form extraction, chart parsing and UI element location.

The catch is that Claude's spatial reasoning has limits. Accuracy is best when the prompt states the coordinate format you expect, for example `[x1, y1, x2, y2]` as top-left and bottom-right corners in pixels, and when you spot-check results visually. Draw the boxes over a sample of pages and look at them before you process at scale.